Anomalous usage patterns are detectable by Anthropic in self-hosted Claude Managed Agents (beta) environments, but detection of that kind falls short of knowing that a key was compromised. Anthropic cannot tell that your environment service key, `ANTHROPIC_ENVIRONMENT_KEY`, has leaked. The key authorizes polling your environment's work queue and submitting results back to sessions, and storing and rotating it are your tasks. On any suspicion of exposure, revoke it and generate a replacement without delay.